A TypeScript service that grades supplier bids doesn't leave its reading loop when the session ends, although the final case contains a `break`. That bare `break` exits only the `switch`. When reading a Claude Managed Agents (beta) session with the TypeScript SDK, label the `for await` loop so that `break loop` exits from inside `switch (event.type)`. Opening the stream and sending events are both awaited, and `send` takes an object with an `events` array.

```typescript
const stream = await client.beta.sessions.events.stream(session.id);
await client.beta.sessions.events.send(session.id, {
  events: [{ type: "user.message", content: [{ type: "text", text: task }] }],
});
loop: for await (const event of stream) {
  switch (event.type) {
    case "session.status_terminated":
      break loop;
  }
}
```

The `task` variable holds the request text. A loop following dynamic workflow runs also uses `break loop` at an `end_turn` idle when no run is open.